For three years, an enterprise architect at an insurer has watched the move off an old policy system slip to "next year." She is looking for any sign that AI-assisted development changes the timeline of such projects.

IDC addressed this in the Business Value Solution Brief for Claude Code, which Anthropic sponsored and summarized on December 3, 2026. Among the four U.S. organizations studied, code modernization and migration initiatives happened over 50 percent faster on average with Claude Code, Anthropic's coding agent. The study presented this as the reason that long-deferred migrations were now in reach. In a proposal, she can quote the result as an average across four organizations, drawn from IDC's interviews with engineering leaders in Q1 and early Q2 of 2026, when most of those organizations were only months into broad production use.